A legal operations manager at a hospitality group is tired of folders called "new letter" and "letter FINAL". She wants names that show at a glance what arrived, from whom, and when.

The litigation-legal plugin in Anthropic's anthropics/claude-for-legal repository names each folder in its `inbound/` directory, which holds incoming legal correspondence, with a slug in this form:

```
[type]-[sender-short]-[yyyy-mm]
```

The type comes first, then a shortened sender name, then the year and month. The folder's README gives these illustrative examples:

- `demand-rec-acme-2026-04` for a demand letter received
- `subpoena-smith-v-us-2026-04` for a third-party subpoena
- `regulator-ftc-inquiry-2026-04` for a regulator inquiry
- `preservation-vendor-2026-04` for a preservation letter received

A demand letter that her team receives would therefore get a folder beginning with `demand-rec`, followed by the sender and the month.